The Admin API lets code do the organization management that is otherwise done by hand in the Claude Console at platform.claude.com. It covers organization members and their roles, invites, workspaces and their members, and API keys. Common uses are automating onboarding and offboarding, managing workspace access, and auditing API keys. Both Claude Console and Claude Enterprise organizations can use it, although most of the Admin API overview applies only to Claude Console organizations.